Server logs that show when each Claude API call was made, but not how many tokens it used, still say something about prompt caching. Because every read renews a cache entry, a request counts as a likely hit if it follows the previous one within the entry's time to live (TTL); a gap exactly equal to the TTL also counts. Stepping through the sorted timestamps and tallying those cases is called simulating the TTL walk.